The Google Sheets prompting tutorial is a lighter-weight version of Anthropic's prompt engineering tutorial. It takes the form of an interactive spreadsheet and is one of two interactive tutorials offered to people learning to prompt Claude, the other being the GitHub prompting tutorial. The spreadsheet is available at https://docs.google.com/spreadsheets/d/19jzLgRruG9kjUQNKtCg1ZjdD6l6weA6qRXG5zLIAhC8.